A high school history teacher prepares lessons with Claude Desktop on a Windows laptop. A colleague mentions a faster stream of app builds that can be less reliable, and the teacher worries that his app has been moved onto it without his knowledge.

It hasn't. The faster stream is the Latest release channel, which Anthropic announced in the Claude changelog on November 17, 2026. A release channel is the series of builds that an installation follows. Stable remains the default channel in Claude Desktop, and Latest is opt-in, so a user receives Latest builds only after choosing them.

To stay on Stable, the teacher needs to do nothing. To confirm his setting, he can look at the Release channel menu on the System page of the app's settings.